After his first typo fix was accepted into the Model Context Protocol (MCP) project, a backend developer wanted to do more. He had been guessing how people gain responsibility by watching who approves pull requests, and he could not work out the pattern.

SEP-2148, "MCP Contributor Ladder", created on 2026-01-15, addressed this gap. It established a formal contributor ladder: a defined set of roles, each with responsibilities and advancement criteria, running from first-time contributor through Core Maintainer. Its purpose was to give community members transparent pathways, so they can see how to grow their involvement and influence in the project.

He can locate his present role, Contributor, on that ladder and read the criteria for the next one, Member. SEP-2148 has Final status and is kept as a historical record of the design as accepted, so later changes are not reflected in it.